A returning owner whose saved profile predates the locale fields does not go through the onboarding interview again. Claude fills the gap in Country, Currency and Financial year end from a connected ledger, or, with no ledger, by asking "Which country is the business in, and what currency do you invoice in?" Nothing else in the `## Business context` block is changed. This handling of older profiles is specified by the `smb-onboard` skill in the Small Business plugin from Anthropic.